**Why `Programs\nodejs` is granted one child at a time in srt**

An application may keep an embedded browser profile in its directory, and `.cargo`, `.config\git` and `.gradle` may also hold excluded paths. Such directories can be listed and passed through, but their children receive access individually, each file through its own entry. The group takes in every child of `%LOCALAPPDATA%` and `%LOCALAPPDATA%\Microsoft`, plus each application directory directly under `%LOCALAPPDATA%\Programs` and `%LOCALAPPDATA%\Microsoft\WinGet\Packages`, so `Programs\nodejs`, VS Code, `pnpm` and Volta. Other listed directories get a single inheriting entry, making later installs immediately readable. These rules belong to the profile read grant of Anthropic Sandbox Runtime on Windows (alpha).